Write retries for Sealed Safety Data are Anthropic's response when it can't write to a customer-owned Amazon S3 bucket in Enterprise Frontier Safeguards (EFS, in beta). They continue for a limited time only, and Anthropic doesn't send the data to Anthropic-managed storage as an alternative. Meanwhile, the workspace's requests keep working for a grace period of up to 24 hours. A normal response from the API therefore says nothing certain about whether the bucket is receiving data.